A site-building tool whose users each want a distinct look cannot vary Claude Sonnet 5's output with `temperature`, which the model rejects. The recommended alternative is to have the model propose options first, which gives users control and breaks the default style. In one version of the prompt, Claude Sonnet 5 lists 4 visual directions for the brief, each with a background hex, an accent hex, a typeface, and a one-line rationale. The user picks one, and only that direction gets implemented.